An automation-minded developer at a veterinary-supply ordering assistant is writing a script to run whenever a new distributor signs up. The draft repeats everything for each distributor, including accepting terms with Anthropic and hooking up the company's storage bucket.

Those steps don't belong in a per-customer script. For a platform offering Enterprise Frontier Safeguards (EFS), which sends customers' Claude safety data to a bucket that the platform or the customer holds, organization setup happens a single time. It has three parts: accept the terms, connect your bucket, and create your workspaces. One workspace can then carry many customers' requests, each tagged with a user profile ID. The company needs Anthropic's approval to offer EFS, which is in beta. Amazon Bedrock and Claude Models on Google Cloud (Google managed) have their own setup steps.